# Input limits and output limits on the Claude API: a case study

A developer wants Claude Sonnet 4.6 to read 350 scanned pages of an old specification and write a large code library in a single reply. The job touches two separate limits, one on what goes in and one on what comes out.

**Input side.** The media limit caps how many images or PDF pages one request may contain. Until March 13, 2026, the cap was 100, which would have forced the developer to split 350 pages across at least four requests. On that date it rose to 600 for requests using the 1M token context window, so 350 pages fit under the count.

**Output side.** The `max_tokens` parameter bounds the length of the reply. On March 30, 2026, Anthropic raised its cap to 300k under three conditions:

- The request went through the Message Batches API.
- The model was Claude Opus 4.6 or Claude Sonnet 4.6.
- The request included the `output-300k-2026-03-24` beta header.

The larger cap was meant for longer single-turn outputs, namely long-form content, structured data and large code generation tasks. The developer's library falls in the third group, so the job belongs in a batch with that header.

**Checking a model's limits in code.** Since March 18, 2026, the Models API has let developers discover what each model supports. That release added three fields to the responses of `GET /v1/models` and `GET /v1/models/{model_id}`: `max_input_tokens`, `max_tokens` and a `capabilities` object. A job runner can call the single-model endpoint before it builds the request and compare the planned input and output sizes with the values returned.